On a developer's high-resolution laptop, an invoice-entry agent clicks well away from every button. On long pages, some screenshots are rejected by the API altogether.

The browser toolset (`browser_toolset_20260801`), a beta helper in the Anthropic TypeScript SDK, expresses coordinates in viewport pixels, in the frame of a full-viewport screenshot. The viewport is the visible part of the page. His driver was capturing the whole scrollable page at the laptop's native scale, so the picture and the click positions disagreed.

The fix is in his `screenshot` member: capture the viewport, not the full page, at device scale factor 1. If he captures at another scale, he has to scale the coordinates himself.

```ts
protected override async screenshot(ctx: BetaToolsetCallContext, input: Beta.BetaBrowserScreenshotInput) {
  return { data: await this.backend.pngBase64(input.tab_id) };
}
```

The SDK never resizes an image, and the API rejects one that exceeds the model's image limits.